**What's the `invalid_grant` bit after the dot in Claude Code's "Could not load Google Cloud credentials" error?**

That is the specific cause. In both `Could not load Google Cloud credentials` and `Could not load AWS credentials`, Claude Code places a detail after the `·` that says why it couldn't obtain credentials. `invalid_grant` reports a revoked sign-in. Other examples are `Could not load the default credentials`, which reports missing application default credentials, and an expired SSO session. Your full message would be:

```text
API Error: Could not load Google Cloud credentials · invalid_grant. Check or refresh your Google Cloud credentials and try again.
```

Running `gcloud auth application-default login` and retrying is the fix to try.